**Why the session's dollar figure doesn't match the bill**

A freelance developer, Tomasz, shows clients a dollar figure after each refactoring session in his TypeScript Agent SDK tool. One client asks whether that number is what Tomasz's plan charged.

It isn't. The figure comes from `session.total_cost_usd` in `SDKUsageReport`, the structured `/usage` report (experimental, exported from Agent SDK v0.3.273). Claude Code computes it locally from token counts, so it is an estimate. The usage-credits spend that the server reports sits in a separate block, `rate_limits.extra_usage`.

The `session` object is still useful as Claude Code's running totals: `total_cost_usd`, `total_api_duration_ms`, `total_duration_ms`, `total_lines_added`, `total_lines_removed`, and `model_usage`, which maps each model name to a `ModelUsage` entry. It is read from the same ledger as `total_cost_usd` and `modelUsage` on `SDKResultMessage`. Tomasz relabels his figure "estimated cost" and adds the lines added and removed beside it.